**Summarizing a long computer-use conversation on the server**

When a conversation grows too large, it can be replaced by a short summary block. In Anthropic's computer-use-best-practices quickstart the work is divided between the two sides. The server makes a separate sub-call to condense the history after total input tokens pass a threshold, and the client discards whatever precedes the summary on the following turn.

```python
cfg.autocompaction_trigger_tokens   # the threshold
cfg.enable_autocompaction           # the switch
```

This server-side context-management edit, a beta feature available only on the first-party API, is switched on by `cfg.enable_autocompaction`.